**`organization_ids[]` on Get Token Usage By Dimension**

`organization_ids[]` narrows a parent organization's report from `GET /v1/organizations/analytics/usage`, a beta Claude API endpoint, to specific child organizations. It takes up to 100 entries, each an organization UUID or an `org_` ID, and requires an API key created at the parent organization level. An ID that isn't one of the parent's child organizations matches nothing. Child organizations with HIPAA readiness enabled are left out of the report, and naming one returns a 400 error. Use `group_by[]=organization_id` for per-organization values.

```
GET /v1/organizations/analytics/usage?starting_at=2026-03-01T00:00:00Z&organization_ids[]=org_...&group_by[]=organization_id
```